# How to Run the Promptfoo Evaluation in the Claude Cookbooks RAG Cookbook

These steps run the evaluation that comes with the Retrieval Augmented Generation (RAG) cookbook in Anthropic's claude-cookbooks repository. The evaluation is driven by Promptfoo.

**1. Check the prerequisites.** Your system must have node.js and npm installed. Installing Promptfoo through npm is one option; the cookbook instead runs it directly with npx, as the commands below do.

**2. Go to the right directory.** Open a terminal and navigate to the cookbook's `evaluation` directory. You do not need to run `npx promptfoo@latest init`, because an initialized Promptfoo config file is already there.

**3. Define two environment variables.** Both must be set before the evaluation starts:

```
export ANTHROPIC_API_KEY=YOUR_API_KEY
export VOYAGE_API_KEY=YOUR_API_KEY
```

**4. Run one of the two evaluations.** To measure the performance of the end-to-end system, use:

```
npx promptfoo@latest eval -c promptfooconfig_end_to_end.yaml --output ../data/end_to_end_results.json
```

To measure the retrieval system on its own, use:

```
npx promptfoo@latest eval -c promptfooconfig_retrieval.yaml --output ../data/retrieval_results.json
```

**5. Read the results.** Once the run is complete, the terminal prints the results for each row in the dataset. To look at the outputs in Promptfoo's UI viewer, run:

```
npx promptfoo@latest view
```

The commands in step 4 save JSON files into the `data` folder, but Promptfoo can write its output file in many formats.